**Code review: choosing the cached block and its lifetime (Claude API, TypeScript SDK)**

The pull request states two goals for prompt caching: mark the system prompt specifically, and keep the entry for an hour. The submitted code reads:

```typescript
const response = await client.messages.create({
  model: "claude-opus-5-6",
  max_tokens: 16000,
  cache_control: { type: "ephemeral" },
  system: "You are an expert on this large document...",
  messages: [{ role: "user", content: "Summarize the key points" }],
});
```

**Comment 1, placement.** This is valid automatic caching, but a top-level `cache_control` caches the last cacheable block in the request, so the code does not name a block. Picking one is fine-grained control, and manual cache control exists for that purpose: put `cache_control` on the content block itself. For a system prompt, turn the string into an array of text blocks so the marker has a block to sit on.

**Comment 2, lifetime.** An ephemeral marker with no `ttl` field has a time-to-live (TTL) of 5 minutes. The one-hour lifetime has to be asked for explicitly with `ttl: "1h"`.

Suggested revision:

```typescript
const response = await client.messages.create({
  model: "claude-opus-5-6",
  max_tokens: 16000,
  system: [
    {
      type: "text",
      text: "You are an expert on this large document...",
      cache_control: { type: "ephemeral", ttl: "1h" }, // 1 hour TTL
    },
  ],
  messages: [{ role: "user", content: "Summarize the key points" }],
});
```

Should five minutes turn out to be enough, delete `ttl` and leave `cache_control: { type: "ephemeral" }` on the block.